**Q: Is there a cap on how many people we can add to Claude Design at once? How should we stage it?**

No strict limit exists, but for Team and Enterprise organizations Anthropic recommends four phases:

1. **Design system setup:** 2–4 trusted designers and design leads from brand and product design create and validate the system, including product templates, and review output for brand consistency before moving on.
2. **Design team:** all designers stress-test the system on real projects and refine it from feedback.
3. **Product and UX:** product managers, UX researchers, and adjacent functions join for faster prototyping.
4. **Broader organization:** everyone, or specific departments.

On Enterprise plans, custom roles with the Design capability (under Artifacts) let you phase access to standalone Claude Design.